**Failing or hanging requests without 5.6 quota in Claude Code**

What happens without access to Opus 5.6 or Sonnet 5.6 depended on the provider after Claude Code 2.1.354 (December 21, 2026). On Claude Platform on AWS, Amazon Bedrock (Mantle) and Claude Models on Google Cloud (Anthropic managed), an account lacking the new model was switched to an older Opus or Sonnet. On Google Cloud's Agent Platform and most Bedrock regions, which that release moved to 5.6, requests fail or hang when there is no quota. The remedy there is to set `ANTHROPIC_DEFAULT_OPUS_MODEL` and `ANTHROPIC_DEFAULT_SONNET_MODEL`.